A veterinary clinic's booking assistant on the Claude API turns phrases like "next Tuesday after lunch" into appointment slots. Five test cases fail under every prompt and every model the developer tries, and he is about to spend a week on what he calls the hard dates.

He should suspect the cases first. In an eval, a 0% pass rate across all variants more often means a broken case than a hard one. Each case should ship with at least one gold answer, a reference solution, that actually passes the grader, which is the code or judge deciding pass or fail.

The spot check is quick: feed each case's reference solution through the grader as if the model had produced it. If the reference fails, the fault lies in the case or its grading, and that needs repair before any more prompt tuning.